**I'm working through Anthropic's "Ship Your First Managed Agent" workshop and saw INC-2190 in the seed memory. I assume a wiped cache would throw a pile of errors and be hard to overlook, right?**

No, the point of this fictional incident is the opposite. In INC-2190, a Redis restart during maintenance emptied the cache of SKU (product item) availability. Each lookup then fell through to the ledger aggregate on `db-inventory`, a query that takes 200 to 500ms uncached.

Requests still succeeded; they just took longer. The write-up's lesson is that SKU availability is fast only because of the cache, and "Anything that bypasses it turns a 40ms endpoint into a 500ms one." An emptied cache or a skipped one has the same effect: latency without errors, which makes the failure easy to miss.